Marisol builds software for a language school and has installed the Zoom plugin for Claude. Her next project has to process students' speech while a class is still running, and she wants to know which part of the plugin holds the background material for that kind of work.

It is the `zoom-rtms` skill. The Zoom plugin is partner-built and lives in the GitHub repository anthropics/knowledge-work-plugins, where this skill is the file `partner-built/zoom-plugin/skills/rtms/SKILL.md`. RTMS stands for Zoom Realtime Media Streams, and the skill is a reference for it. Its description says to use it after routing to a live-media workflow, when the work involves processing real-time audio, video, chat, transcripts, screen share, or contact-center voice streams. Marisol's project handles live audio, so the skill applies once her task has been routed to such a workflow.